The history rule for Claude Opus 5.6 (`claude-opus-5-6`) covers Messages API requests that send `thinking` blocks from previous responses back to the model. It says that the earlier turns of the conversation must stay unchanged. A request that returns thinking blocks along with edited earlier turns can get a 400 error. The rule holds no matter which model the code is migrating from, and code coming from Claude Opus 5.5 should be checked for such edits before the switch.